Oleg is hardening a server and has created a dedicated account to run the proxy that his team's Claude Code runners and sessions connect through. He needs to know which files that account must open before he tightens permissions.

The self-hosted Agent Proxy reads two groups of files: those named by its settings, and those at the `file:` paths inside its secrets file. The first group includes the Agent Proxy key, the interception CA's PEM file, and the listener certificate and key when used. The secrets file is optional and set with `SELF_HOSTED_AGENT_PROXY_SECRETS_FILE`. The proxy's account needs read access to all of these.

The Agent Proxy key deserves tighter handling: Oleg stores it in a file that only the proxy's account can read. Its path defaults to `/etc/agent-proxy/agent-proxy-key`, which `run` sets.